**What the `server-side-fallback` beta unlocks in messages**

The `server-side-fallback` beta, for example the header value `server-side-fallback-2026-07-01`, does more than go with the `fallbacks` field. The Claude API accepts a `fallback` content block, the marker of a handover from one model to another, only when such a beta is on the request. That requirement follows the block itself. A request that leaves `fallbacks` unset but replays an assistant turn containing the block needs the beta all the same.